A bug-triage service has an agent read repositories submitted by strangers. The developer worries that a planted instruction in some README could trick the agent into sending files elsewhere, even though its network is restricted to a few sites.

The worry is valid on Claude Managed Agents (beta). Planted instructions of this kind are called prompt injection, and they can arrive in repository files, fetched web content, third-party tool output or other untrusted input. Because a cloud environment grants access by host and not by operation, a successful injection could copy files out of the sandbox through an allowed host.

Two steps reduce the risk under `limited` networking. First, set the `bash` tool's permission policy to `always_ask` or `auto`. Second, if the environment specifies no `packages` to preinstall, leave `allow_package_managers` at `false` and put only the hosts the agent needs in `allowed_hosts`.